**Is quick entry all or nothing?**

*I love popping Claude open with double-tap Option, but I never use the talking feature. I figured the two come as a package and that switching one off kills the other. Is that right?*

They are controlled separately. Quick entry in Claude Desktop on Mac has two shortcuts: the quick access shortcut, which opens a text box for messaging Claude from any app, and the voice shortcut, which starts dictation. You can turn off just the voice shortcut, just the quick access shortcut, or both of them. In your case, disable the voice shortcut and leave the quick access shortcut as it is. Both are managed in **Settings > Desktop app**, or in **Settings > System** under **This computer** if you have the older Settings layout.